**Enterprise Frontier Safeguards sounds like the most locked-down option, so shouldn't our protected health information go there?**

No. Do not send protected health information (PHI) to a workspace that uses Enterprise Frontier Safeguards (EFS). The feature, in beta on Claude Platform, is not a HIPAA-eligible service, and your Business Associate Agreement (BAA) with Anthropic doesn't cover it.

The boundary is also wider than the one workspace. Putting PHI in a neighboring workspace with EFS turned off isn't enough, because PHI has to stay out of the entire organization that gets EFS. Run workloads that process PHI in a different organization, one that doesn't get EFS.